An online furniture shop wants a support agent that drafts replies and consults the shop's help center, with no other powers. The team also worries that a colleague will switch on another tool next quarter and forget to restrict it.

In Claude Managed Agents (beta), one toolset entry covers both needs. This Python entry disables every built-in tool, enables three, and gives each a permission policy, the setting that decides whether the server allows a call, holds it for approval, or evaluates it:

```python
toolset = {
    "type": "agent_toolset_20260401",
    "default_config": {
        "enabled": False,
        "permission_policy": {"type": "always_ask"},
    },
    "configs": [
        {
            "name": "read",
            "enabled": True,
            "permission_policy": {"type": "always_allow"},
        },
        {
            "name": "write",
            "enabled": True,
            "permission_policy": {"type": "auto"},
        },
        {
            "name": "web_fetch",
            "enabled": True,
            "allowed_domains": ["help.example.com"],
            "permission_policy": {"type": "auto"},
        },
    ],
}
```

`allowed_domains` confines `web_fetch` to the help center. The `always_ask` in `default_config` handles the forgetful colleague: a tool enabled later with no policy of its own falls back to `always_ask`, so its calls wait for approval.